**I'm starting a background review on a disease area, and I keep hopping between paper searches, target lookups and trial listings. Can the Bio Research plugin for Claude cover all of those, or would I need several plugins?**

One plugin covers them. With the Bio Research plugin for Claude, a researcher can do four kinds of lookup:

- Search biomedical literature via PubMed and preprint servers.
- Access journal articles.
- Explore drug target databases.
- Browse clinical trial registries.

All four are available from Bio Research itself, which packages 10 MCP server integrations and 6 analysis skills. For your review, that means the paper search, the target lookup and the trial check can each be done through the same plugin.